Outlier runs can skew the aggregates of a skill benchmark, a skill can significantly lengthen execution time, and resource usage can vary widely between runs. Detecting these three effects means looking at time_seconds, tokens and tool_calls. A sample resulting note is "Token usage is 80% higher with skill, primarily due to script output parsing". This examination is the metrics step that `agents/analyzer.md` assigns to the skill-creator plugin's analyzer agent in benchmark mode.